SEP-1024, created 2025-07-22, names supply chain attacks as one of the threats that its consent requirement addresses. Under this Final Model Context Protocol (MCP) proposal, a client supporting one-click local server configuration must display the exact command without truncation, along with all arguments and parameters, before running it. That creates visibility into MCP server installation commands. Risks remain even so, including commands crafted to appear legitimate. The proposal is preserved as a historical record, while the current MCP specification carries the authoritative requirements.